Everyone able to work with Claude in a Slack channel or workspace can direct Claude to call an outside service with the secrets stored in the Bundle attached there. If an inventory system's API key can do far more than Claude's tasks call for, all of those people can have Claude use that key. Narrow the key's permissions to what Claude requires before handing it over. The stored key in this situation is a Claude Tag Bundle credential, created through the Claude Tag API (beta, for Claude Enterprise organizations only).